Contacts rated Strong on a seller's qualified list can be enrolled or added to a call list, and Claude is instructed to offer those options to the seller at the point of saving the list. The instruction comes from step six of List Mode, the part of the Common Room plugin's prospect skill that handles pasted or attached emails, LinkedIn URLs and domains. For carrying out either action, it names contact-actions.